The prompts behind a workplace chat assistant took months to tune, and its product manager fears that switching to a newer model means rewriting them all. A testimonial about Slackbot on Anthropic's Claude Platform page describes one upgrade where that was unnecessary. The customer ran Claude Sonnet 5.5 against Sonnet 5 on its offline Slackbot evals, which are evaluation tests of the assistant, "without changing any of our prompts." Sonnet 5.5 did better on almost all of them, though not every one. It also took fewer steps and used about 14% fewer output tokens, the units of text a model generates. The customer said quality and speed matter most when someone gives Slackbot a task, and that Sonnet 5.5 lets Slackbot deliver better outcomes faster.